An application on Claude Opus 5 that plans to raise or lower effort between turns, and wants its prompt cache intact, must not turn thinking off. With `thinking: {"type": "disabled"}` in the request, the Claude API answers that switch with a 400 error, and it does the same at `max` or `xhigh` effort. Sending `thinking: {"type": "adaptive"}` works, as does dropping the field (named `Thinking` in C# and Go). The switch itself is a per-message `output_config`, available on supported platforms.